**Worked example: three budget errors in one afternoon**

A developer is testing extended thinking on the Claude API with `claude-haiku-4-5-20251001`, one of the supported models. Extended thinking uses the thinking type `"enabled"` and a fixed reasoning budget, `budget_tokens`. The first requests send no beta.

**Attempt 1: `budget_tokens` 500, `max_tokens` 4000.** The API returns a 400 `invalid_request_error`:

```text
thinking.enabled.budget_tokens: Input should be greater than or equal to 1024
```

The smallest allowed budget is 1,024 tokens, and 500 falls short of it.

**Attempt 2: `budget_tokens` 4000, `max_tokens` 4000.** Another 400 `invalid_request_error` comes back, opening with "`max_tokens` must be greater than `thinking.budget_tokens`." Interleaving isn't in effect, so the budget has to be strictly smaller than `max_tokens`, and a tie fails.

**Attempt 3: `budget_tokens` 4000, `max_tokens` 8000.** Both rules are now satisfied. Keeping `max_tokens` at 4000 and lowering the budget to 2000 would have satisfied them too.

Later, in a separate tool-using agent, the developer notices thinking only at the start of each turn. That agent runs on a model where interleaving works, so the developer adds the `interleaved-thinking-2025-05-14` beta to get thinking after tool results. They also set a budget bigger than that model's context window, which triggers the third 400 `invalid_request_error`:

```text
`thinking.budget_tokens` should not exceed maximum possible tokens in the context window.
```

Under the interleaved thinking beta, the context window caps the budget. Bringing `budget_tokens` down to the window size or below clears the error.